**Can sandboxed code reach my own tools?**

*So I've defined an inventory lookup tool, and Claude also has the code execution sandbox. Could a script running in there call my lookup itself? No idea what that would be called.*

The feature is named programmatic tool calling. It lets code running inside the code execution container call the tools you define. It arrived with `code_execution_20260120`, and because each version builds on the previous one, `code_execution_20260521` has it too. The earlier `code_execution_20250825` covers Bash commands and file operations only. Model choice matters: Claude Haiku 4.5 accepts the newer tool types, but programmatic tool calling isn't available on it, and those versions behave like `code_execution_20250825` there.